**Removing hard-coded paths from a shared script**

Owen, a build engineer, has a Node script that Claude Code runs after edits. It has his own folder path written into it, so it breaks on teammates' machines. He also wonders whether changing how the script is launched would take any variables away.

The script is a command hook, which Claude Code runs in one of two forms: exec form when `args` is set, spawned with no shell, and shell form when `args` is omitted. Both forms support the same path placeholders. In either one, the script can read the `CLAUDE_PROJECT_DIR` environment variable:

```javascript
const projectDir = process.env.CLAUDE_PROJECT_DIR;
```

If Owen later packages the hook in a plugin, its scripts can additionally read `CLAUDE_PLUGIN_ROOT` and `CLAUDE_PLUGIN_DATA`. Moving between exec form and shell form doesn't change access to these variables.